**Which model a project chat starts on**

A user of Claude Desktop on third-party (3P) can save a model for new projects in **Settings**, and from version 19.28495.1 a new project chat opens on it as long as the model list still includes it. A user with nothing saved gets the default model. When the saved model is no longer listed, the fallback is the default model, though from version 20.10192.0 a replacement model is used if one exists. These rules describe a configuration that leaves `alwaysStartWithDefaultModel` unset.